**Two sister products, two starting points**

A packaging-design group owns two products that both want to offer brand clients unstored Claude requests through Amazon Bedrock. One team reaches Claude solely through Bedrock and has never registered with Anthropic. The other already keeps its user profiles, whose IDs identify end customers on requests, on Claude Platform on AWS.

Their paths to zero data retention (ZDR) differ. The Bedrock-only team may have no Anthropic organization, so its admin creates a free account in the Verification Portal at https://portal.anthropic.com and selects **Company or organization**. This comes before anyone requests access in AWS. The team creates its user profiles in that organization later.

The second team doesn't pick an organization on its own. The usual choice is the Claude API organization that holds the profiles, and since its profiles are on Claude Platform on AWS, it asks the Anthropic account team how to get ZDR.